Six tools are listed for the Claude marketplace plugin that drafts legal documents from a firm's approved templates. Four have "submission" in their names, and two refer to forms:

```
create_submission
update_submission_answer
submit_submission
get_submission_generated_documents_url

search_forms
get_fields_by_form
```

Together they make up the tool set of the Smarter Drafter MCP, the connection between Claude and Smarter Drafter's document automation engine.